A bicycle retailer has Python code that takes a customer's question and gets an answer from Claude. The developer can run it locally, but the shop's website has no way to send it a message or receive a reply.

The missing piece is an API wrapper, a simple layer that exposes the code as an HTTP service. A real-time Claude support chatbot needs such a service to be deployed. Flask and FastAPI are two example choices for building it.

In a basic design, the service could accept the user's input and send back the Assistant response, meaning Claude's reply, in its entirety. A question about tire sizes goes from the website to the service, and the finished answer comes back. The service could also offer Server-Sent Events for streaming, caching, and context retention. A web interface for customers completes the deployment.